**`client.beta.sessions.events.send` with a `user.message` event**

`client.beta.sessions.events.send` is the Python SDK method that delivers events to a Claude Managed Agents session. It takes a `session_id` and an `events` list. An event whose type is `user.message` is a user turn, and its `content` is a list of blocks; a text block has `"type": "text"` and a `text` string. In the code, `session` is a session created earlier and `client` is an `Anthropic()` client.

```python
client.beta.sessions.events.send(
    session_id=session.id,
    events=[
        {
            "type": "user.message",
            "content": [
                {
                    "type": "text",
                    "text": "List the three most recently updated repos in the anthropics org.",
                }
            ],
        }
    ],
)
```